A city treasure-hunt app on Claude Sonnet 5.6 stores the final location in its system prompt, marked as not to be revealed. The chat screen prints every content block it receives, and after a long afternoon a block summarizing the whole hunt shows up on a player's phone.

That is the `compaction` block from threshold compaction, a beta Claude Messages API feature enabled with a `compact_20260112` edit and the `compact-2026-01-12` header. On Claude Sonnet 5.6 and Claude Opus 5.6, the default summarization prompt tells Claude to leave out values that system messages protect. This is an instruction, and the summary can still include confidential values. It should not be displayed to end users. In Python, the app keeps the block in history and hides it on screen:

```python
messages.append({"role": "assistant", "content": response.content})
visible = [b for b in response.content if b.type != "compaction"]
```